`read:spend_limits` shows an Enterprise Admin API key the spend limit that applies to each member and the increase requests members have made. Acting on that information in the Spend Limits API is the job of `write:spend_limits`, which approves or denies those requests and sets or clears per-user limits. The write scope does not cover the read endpoints.